Marcus, an IT administrator at a law firm on Claude Enterprise, loops over a list of add-on IDs to record who each one is meant for. Most calls succeed, but one add-on owned by an individual paralegal keeps coming back as not found, even though the ID is typed correctly.

That 404 is expected. The Plugins API endpoint `GET /v1/organizations/plugins/{plugin_id}/installation_settings` lists installation settings, the records that say which members a Plugin is for, and only organization-owned Plugins have them. A member-owned Plugin has shares in their place, so this path answers 404 for it.

Marcus should call List Plugin Installation Settings for organization-owned Plugins only, or let his script handle a 404 without stopping. Retrying the request or retyping the ID changes nothing while the Plugin is member-owned.